`passWord`, `zak`, `tk` and `obfToken` are the authentication parameters of `ZoomMtg.join()` in the Client View of the Zoom Meeting SDK for Web, and all are strings. `passWord` holds the meeting password and is spelled with a capital W. `zak` is the host's ZAK token, which is required to start a meeting. `tk` is the registration token, used if one is required. `obfToken` is the App Privilege Token for the 2026 requirement.

```javascript
ZoomMtg.join({
  signature: string,
  meetingNumber: string | number,
  userName: string,
  passWord: string,
  zak: string,
  tk: string,
  obfToken: string,
});
```